`agent_toolset_20260401` is the toolset wrapper for built-in tools on a Claude Managed Agents agent. The launch-your-agent skill's troubleshooting list says a 400 on agent create that mentions "tools" means the built-in tools were listed individually. The fix is to send the wrapper, adding `configs` overrides if needed:

```json
"tools": [{"type": "agent_toolset_20260401"}]
```

Individual entries such as `{"type":"bash"}` should never be used, according to the skill.